**Code review: removing the Files API beta header**

The pull request drops `anthropic-beta: files-api-2025-04-14` from a Python service's raw HTTP requests to the Claude Files API. The part of the service that uses the SDK is unchanged:

```python
files = client.beta.files.list()
```

**Comment 1: urgency.** This migration is optional. The Files API is out of beta and requires no beta header, but requests that still send the old one continue to work and return the beta response shapes. We can take the time to finish the job in one change.

**Comment 2: the SDK call.** Earlier SDK releases attach the header to calls in the `client.beta.files` namespace even when no beta names are passed. Staying in that namespace removes the header only on releases that have stopped sending it. Please switch to the stable namespace:

```python
files = client.files.list()
```

Our Go service needs the matching change from `client.Beta.Files` to `client.Files`, and the Java service from `client.beta().files()` to `client.files()`.

**Comment 3: pagination will break.** The raw HTTP loop reads `has_more` and sends `after_id`. Those belong to the beta list shape, `{ data, has_more, first_id, last_id }`. Without the header, the response is `{ data, next_page }`, and sending `before_id` or `after_id` produces a 400 error. Pass `next_page` back as the `page` query parameter, or use the SDK auto-pagination helpers. To look up known files, up to 100 `ids[]` can be sent instead.

**Comment 4: file objects.** Expect a new field. `expires_at` is always present without the header, with `null` meaning no expiration. `Content-Type` on the uploaded file part also becomes optional and is detected when omitted.